**Delivering an interruption so Claude Sonnet 5.5 accepts it as the user's**

For Claude Sonnet 5.5 to recognize mid-task input as coming from the user, that input has to arrive as a user turn. Put the tool results first, then append the person's words as a text block following the final `tool_result` in the same user message. If the harness has something of its own to say on that step, such as a reminder, send it afterward in a separate mid-conversation system message. Combining the notice and the user's words into one block is ruled out in every case.